**Untrusted input in the browser use tool: what counts**

The browser use tool (`browser_toolset_20260801`) sends page data to Claude through the results your application returns, and everything a page supplies should be treated as untrusted. That covers the values you report in a `browser_state` content block: tab titles, tab URLs, and each download's `url`, `path` and `error`. When building page reads, draw on what the page renders, either the accessibility tree or the visible text. Raw DOM source should not be used, so that hidden text doesn't reach Claude.